Readers of an interactive fiction app stare at a blank page while Claude writes the next scene, because the C# backend waits for the whole reply before showing anything. The developer wants output to appear as it arrives and is scanning the client's method list for something suitable.

The methods to look for in the Anthropic C# SDK are the streaming ones. They return a stream of response chunks, and each chunk can be processed individually as soon as it arrives, with no wait for the full response. Their return type is `IAsyncEnumerable`, which C# consumes with `await foreach`. They generally correspond to SSE (server-sent events) or JSONL responses.

Spotting them is easy: a streaming method always has a `Streaming` suffix in its name, even if no non-streaming variant exists. For scene generation, the match is `client.Messages.CreateStreaming`.